**Q: New to Claude Security here. How do I let teammates into my project without handing everyone the keys to its settings?**

Open the project, click "Share", and give each member a role. Claude Security (in beta on Enterprise plans) has three project roles:

- **Full** lets someone manage findings, settings, and who has access.
- **Triage** lets someone view findings, update their status, and start fixes.
- **View** is the third role.

Developers who will work through vulnerabilities but shouldn't change the project's configuration fit Triage. Keep Full for the people you trust to alter settings and access. If naming members one by one isn't what you want, a project can also be shared with your whole organization.